**Running the GitHub MCP server on the user's device**

GitHub calls can originate from a process on the user's own machine, whether the target is github.com, an Enterprise Cloud tenant on `ghe.com`, or an Enterprise Server instance. On a proxied network, those calls follow the proxy that the app resolves for the host serving the GitHub API. This is the local connector of Claude Desktop on third-party inference, a bundled copy of github-mcp-server. It starts when a `managedMcpServers` entry carries its two required fields, a unique user-facing `name` and `server` set to `github`:

```json
{"name": "GitHub", "server": "github", "clientId": "OAUTH_APP_CLIENT_ID"}
```

`clientId` is optional only in version 20.10192.0 or later.